The `ncr-writeup` skill in Anthropic's Claude for Manufacturing plugin scopes the suspect quantity on a nonconformance report (NCR), meaning the number of parts that may be affected. It tells Claude to work from the work order quantity, the lot and the production window, to reason explicitly from the suspected mechanism outward, and to state the assumption. Where traceability is incomplete, the scope widens and the report says why. Claude is told never to narrow the scope to make the number look better.